**Q: Where in a Claude API request does an elapsed-time note go? Updating a line in the system prompt before each call seems simplest.**

Leave `system` untouched; rewriting it is the one placement to avoid. Append the clock as a new message that comes after the newest user message. Where the model accepts a mid-conversation system message, which is a system message placed inside the conversation instead of in the `system` field, use that form for the clock. Check support for your model first, since acceptance depends on the model.

Showing elapsed time is meant for cases where wall-clock time matters, and it goes with telling Claude that time matters. Anthropic's published runs finished sooner and cost less per task this way, at a small score cost, so validate it on your workload.